An engineer adding Claude to a PHP helpdesk application can't find the line where he is supposed to tell the library which HTTP client to use. He also wonders which client to install in the first place.

With the Anthropic PHP SDK (PHP 8.1.0 or higher), that wiring step isn't needed. The SDK does its HTTP through PSR-18, a standard interface for PHP HTTP clients, and it automatically discovers any PSR-18 client installed in the project. Creating the client is enough:

```php
$client = new Client();
```

As for which one to choose, Guzzle is recommended. The reason is streaming: the SDK configures Guzzle for it with no additional setup, which suits a helpdesk that will show draft replies as they arrive. He can install the two together:

```bash
composer require "anthropic-ai/sdk" "guzzlehttp/guzzle:^7"
```